`status` is the value that tells a platform whether an Anthropic program applies to a Claude Platform user profile, the record for one end customer. It sits in the object stored under a program's key in `programs`. `active` means the program applies, and otherwise it reads `pending` or `rejected`. All user profiles carry all program keys, so finding a key proves nothing. In this abbreviated example, `cyber` is present but does not apply:

```json
{
  "programs": {
    "cyber": { "status": "pending" }
  }
}
```